Pods in the runners' namespace shouldn't be able to target the nodes where the proxy runs. That matters when one Kubernetes cluster holds both the self-hosted Claude Code runners and the pod for the self-hosted Agent Proxy, which is in public beta, because other workloads must not run on the proxy's node. The control to add in this shared-cluster setup is an admission policy that refuses such pods.